A bare `break` inside a TypeScript `switch` leaves only the `switch`, so a client reading Claude Managed Agents (beta) events needs a label to stop reading altogether. Writing `loop: for await (const event of stream)` supplies it, and `break loop` inside `switch (event.type)` then ends the iteration. The stream itself comes from `const stream = await client.beta.sessions.events.stream(session.id)`. Events go to the session through `await client.beta.sessions.events.send(session.id, { events: [...] })`.